**I've used the Anthropic Python SDK for years. Where in the client do the Claude Tag Bundle methods live, and is there a beta header?**

Bundles, the named sets of access that you attach to Slack channels or workspaces, sit under `client.beta.organization.claude_tag.bundles`. The client is an ordinary `anthropic.Anthropic()`:

```python
client = anthropic.Anthropic()

bundles = client.beta.organization.claude_tag.bundles.list()
```

The Claude Tag API is in beta, and its beta header is `experimental-claude-tag-2026-10-21`. Availability is restricted to Claude Enterprise organizations, so confirm that yours is one before building on it. The key in `ANTHROPIC_API_KEY` must be an Enterprise Admin API key, with `read:claude_tag` for a call like the one above and `write:claude_tag` for changes.